**Q: My desktop agent built on Claude's computer use tool keeps hitting cookie banners and terms-of-service checkboxes. Can it just click through them? And what about a checkout page?**

Route all three to a person. For the computer use tool on Claude Platform, which gives Claude mouse, keyboard and screenshot control, a recommended precaution is to have a human confirm two kinds of step. The first is any decision that might have meaningful real-world consequences. The second is any task requiring affirmative consent, and your examples land squarely there: accepting cookies, agreeing to terms of service and completing financial transactions are all cases of it. Since your application executes every action Claude requests, it's the place to pause and ask someone for confirmation.